A developer building a sales reporting tool for use in Claude has two things to show people: a brief "report saved" confirmation and a dense chart they will want to explore. He is wondering how such different content would appear in a chat.

Interactive connectors, which are connectors that open live apps inside a Claude conversation, appear in two ways. Inline cards are compact components embedded in the conversation, and they show summaries, confirmations or quick actions. That suits his saved-report notice. Fullscreen view is an immersive interface for complex interactions like data visualizations or document editing, which suits the chart. In fullscreen view the conversation composer, the box for typing messages, remains available, so a sales manager studying the chart can continue chatting with Claude.